**Q: I've listed everything in the Plugins API and can't find a plugin that Anthropic publishes. Surely it's in there somewhere? I need its ID for our Claude Tag automation.**

It isn't there: Anthropic-published plugins don't appear in the Plugins API listing. You discover the ID by comparing two reads of a Bundle, the object that gives Claude tools in Slack:

1. Pick a Bundle that should run the plugin, and read its plugins with the Claude Tag API (beta, Claude Enterprise only).
2. Add the Anthropic plugin to that Bundle in claude.ai.
3. Read the Bundle's plugins again. The `plugin_` ID that wasn't there before is the one you want.

The same ID works with your other Bundles, so you don't need to repeat the comparison for each.